**Q: Does the ip-legal receive mode give me a legal opinion on whether the sender's claim holds up?**

It does not. Step 2 of receive mode in the cease-desist skill, from the ip-legal plugin in Anthropic's claude-for-legal repository, is described as a structured read of the incoming letter's assertion rather than a legal opinion. It covers five areas: rights validity; plausibility of confusion, similarity or infringement; overbreadth; timing; and forum, meaning where the sender would sue and whether you have a declaratory judgment opportunity.

For rights validity, Claude is told to check asserted registrations in USPTO TSDR, EUIPO eSearch and Copyright Office records and to flag any that look dormant or not in force. Common-law claims are judged on the evidence the sender actually cites.